Switching on catalog search in a Claude API Messages request takes one short entry in the `tools` list. That entry carries just a `type` and a `name`, whereas an application-defined tool such as `get_weather` is written with a description and an input schema. The entry names a variant of the tool search tool, which is available on Claude 4.5 and later models. In Python, either of these dictionaries enables it:

```python
{"type": "tool_search_tool_regex_20251119", "name": "tool_search_tool_regex"}
{"type": "tool_search_tool_bm25_20251119", "name": "tool_search_tool_bm25"}
```